Fallback credit belongs to one API on Claude Platform: the Messages API, where it has beta status on select models. It makes retrying a refused request on another model cheaper. The refusal returns a token, and a retry that sends the token is billed as though the conversation had been on the second model from the start. Managed Agents do not offer the feature. A refused turn in Managed Agents is handled as Anthropic's Refusals and fallback guide describes, without fallback credit.